**A spend summary from the Claude API shows `"amount": "50000"` for one member, which I read as $50,000. Another row has `null`, so that person has unlimited spending. Correct?**

Both readings are off. In the Claude API's `SpendSummary` object, `amount` is the effective limit as a non-negative integer decimal string in the minor unit of `currency`. For USD that unit is cents, so `"50000"` means $500.

A `null` amount means that no limit applies for that row's `period` only. Each period resolves independently, so another period may still cap the member. For instance, a row with `"period": "daily"` and a `null` amount tells you there is no daily limit, but a weekly or monthly limit could still apply to the same person.